Luis supports staff at a language school that teaches over Zoom. He would like a small app that fetches the score Zoom gives a meeting for its quality, and he needs the permission string for that call.

The partner-built Zoom plugin in Anthropic's knowledge-work-plugins repository ships a granular scopes reference, a set of tables matching Zoom API endpoints with the OAuth scopes (permission strings) they require. Its Zoom Account Dashboards table lists the endpoint Get meeting quality scores twice, once for each variant:

```
dashboard:read:meeting_quality_score:admin
dashboard:read:meeting_quality_score:master
```

Luis requests one of these two strings. He copies it exactly, since the endpoint name says "scores" while the scope ends in the singular `meeting_quality_score`. It is also a different scope from `dashboard:read:meeting`, which the table assigns to Get meeting details.